Before recommending an add-on to the managers she supports, Yuki, an HR business partner, wants to know how much ground it covers. Does it touch only evaluations, or also goals, feedback and regular check-ins?

The tool list on the Claude marketplace page for the Lattice plugin answers this. It shows 20 tools, and their names point to seven subjects:

- employees and departments, as in `find-employees` and `list-departments`
- reviews, as in `find-reviews` and `submit-review`
- updates, as in `save-draft-update`
- feedback, in `find-feedback`
- goals, in `list-goals-for-employees`
- grow competencies, in `list-grow-competencies-for-employees`
- one-on-ones, in `find-one-on-ones`

Reviews account for the largest share, with eight of the 20 tools. The listing gives the tools by name only, so Yuki is reading the coverage from the names. They belong to Lattice MCP, which the listing says connects performance-management context into Claude.